Somewhere in a tool-using application, a function takes the input the model supplied for a tool call and reads it. When that function dates from Claude Opus 4.1 or Claude Opus 4.5 and the application is about to call Claude Opus 5.6 through the Messages API, review it first. This is the tool input check in the Claude Opus 5.6 migration checklist, and those two older Opus versions are the only starting models it's assigned to.